**`enduserAttribution`, `trustBootstrapLocalExec`, `inferenceGatewayHeaders`: removed (3P)**

These three key names were removed from third-party (3P) Claude Desktop configuration in v2.37337.1 (2026-10-13), a breaking change; use `endUserAttribution`, `trustBootstrapDelivery`, and `inferenceCustomHeaders` instead. A leftover old name became an unrecognized key. End-user attribution was then on, except in the Windows registry, where names ignore case and `enduserAttribution` still reads as `endUserAttribution`. A `bootstrapUrl` set by device management (on Windows, machine policy only) was trusted without asking each user. No custom inference headers were sent.